The ad-manager skill in Anthropic's Small Business plugin tells Claude, through its diagnostics reference, which metric to put first when reading an ad account. Claude is to lead with cost per result when tracking exists, and to lead with cost per closed job when the CRM (customer relationship management system) can supply it. The reference adds a flat prohibition: "Never lead with impressions." Impressions are the count of how many times an ad showed.